To restrict a chat search to threads, Anthropic's enterprise-search plugin sends `is:thread` in place of the enterprise filter `type:thread`; to find messages with files, it sends `has:file` in place of `type:file`. Author filtering accepts two forms, so `from:sarah` can stay as it is or turn into `from:<@USERID>`. No translation is needed for `in:engineering`, `after:2025-01-01` or `before:2025-02-01`. These conversions make up the filter mapping for `~~chat` (the placeholder for whichever chat tool is connected) in the plugin's search-strategy skill.